With content scanning enabled in a Claude Enterprise organization, a Plugin version that only earned a `warn` in `content_scan.assessment` can still be made the served version. Three outcomes block a version: the assessment `fail`, the assessment `unknown`, and a `content_scan.status` of `errored`. In any of those cases, the Update Plugin endpoint of the Plugins API, `POST /v1/organizations/plugins/{plugin_id}`, refuses the request with HTTP 400 and reports `scan_failed` as the `error_code`.